There is no undo for shutting off an App Attest app's access to Claude: the only way back is a new app integration, with the app updated to the new client ID. The shutdown hits every bundle ID in the integration, revokes tokens already issued and stops devices from requesting more. Use it for a compromised or retired app built on Claude for Foundation Models (Swift, beta). Find the integration at `platform.claude.com/keys/app-integrations`, which covers all of your organization's workspaces, then choose **Revoke** from the row's three-dot **More actions** menu.